**I assumed Armanino just picked Claude on a hunch without comparing it to anything. Is that how it went?**

No. Armanino ran a formal evaluation of the models available on Amazon Bedrock, led by Maliq Lawrence, a Product Manager at the accounting firm. His finding, quoted in Anthropic's case study, centered on tone. "Many of the other LLMs we've evaluated produce responses that are too robotic for our use cases," he said, adding that they would not meet Armanino's expectations for use in customer-facing workflows. LLMs here means large language models. Lawrence drew the contrast directly: "Claude is different, it provides a really personalized feel."